Elena's agent compiles a weekly inventory report for her bike shop. It should post a short note to the team chat and email the full file to her supplier, but neither account is connected, so she needs to know which fields the stand-in messages must carry.

Anthropic's launch-your-agent skill, a Claude Code skill for Claude Managed Agents, includes template schemas for mocked connectors.

`slack.post_message` requires `channel` (a channel name or ID) and `text` (the message body, in markdown). An optional `thread_ts` names a thread to reply in.

`email.create_draft` / `email.send` requires `to`, `subject` and `body_markdown`. The optional fields are `cc` and `attachments`, and attachments are given as paths under `/mnt/session/outputs/`. Elena's email payload could look like this:

```json
{"to": ["orders@example.com"],
 "subject": "Weekly inventory",
 "body_markdown": "Report attached.",
 "attachments": ["/mnt/session/outputs/inventory.csv"]}
```